Title, description, path, authors and categories are the five details that a new notebook's entry in `registry.yaml` carries. That entry is written after the notebook has been created in the directory that suits it. First-time contributors also put their author info into `authors.yaml`, a step needed only when the contributor is new. Quality checks and a PR finish the job. This four-step procedure is how a cookbook gets added to Claude Cookbooks, the anthropics/claude-cookbooks repository.